Intrinsic-bar checks and confusion-factor analysis remain useful without database access, as long as they are labeled honestly and limited to marks the user named or that arose in conversation. What is ruled out is passing off model knowledge as search findings. The output must disclose that TESS, Solve Intelligence, Descrybe, CourtListener, state registries, Madrid/WIPO and common-law sources went unsearched, and that no conclusion about availability can come before a knockout or full search. The disclosure opens with "No database search was run," wording that Anthropic's `/ip-legal:clearance` trademark skill (claude-for-legal repository) requires whenever no search connector is available.